**What Chat and Cowork unified leaves out**

The Chat and Cowork unified line in a Claude Team organization's reports is limited to chat and Cowork activity from members who have the new unified Claude experience, the experience that merges those two. It does not absorb other products, each of which keeps its own reporting line. Claude Code usage, for example, is still reported under Claude Code, and Claude in Chrome usage is still reported under Claude in Chrome.